**Two quick ones for Claude Desktop MDM: what key sets our organization's plugins endpoint, and what key allows Auto mode?**

The endpoint is `organizationPluginsUrl`, a string. Auto mode is governed by `autoModeEnabled`, a boolean described as "Allow Auto mode". Both are MDM key names for plist or registry deployment, and both first shipped in Claude Desktop v1.10628.0, released on 2026-06-02.

A similarly named key can cause mix-ups. `orgPluginSettings` is a separate setting, an object for organization plugin settings that v1.8089.0 (2026-05-19) had added earlier. When you want to give Claude Desktop the organization plugins endpoint, the key to set is `organizationPluginsUrl`.